Parallel agent workflows, which run several agents simultaneously, are recommended by Anthropic when work divides into independent subtasks or when multiple perspectives on the same problem are needed. One form is sectioning, where different agents handle different aspects, such as one processing queries while another screens for safety issues. Another is evaluation, where each agent assesses a different quality dimension. A third is voting, where multiple agents analyze the same content and their assessments are aggregated.